`Could not verify the gateway's TLS certificate` ends a Claude for Government sign-in in Claude Code (early access) when, most likely, Claude Code doesn't trust the certificate's issuer. The agency's own TLS inspection is one such issuer. Add the issuer's root certificate to the device's certificate store, or to a bundle that `NODE_EXTRA_CA_CERTS` names in the managed settings, then restart Claude Code. Use one of those two places, not the place the message itself suggests.